A DevOps engineer inherits a Zoom chat project whose credentials are kept separately for the user version and the bot version. The secrets are all on disk, yet the running server behaves as though some were missing.

The Team Chat runbook in the partner-built Zoom plugin (anthropics/knowledge-work-plugins) has a check for runtime env loading. It applies when credentials are split by mode. In that case, the developer should verify that the server loads the actual files at runtime:

- `project/team-chat-api/.env`
- `project/chatbot-api/.env`

The runbook's warning is direct: "Do not assume root `.env` is enough." The engineer's task is to confirm what the server process really reads when it runs, since the presence of the two mode-specific files in the project does not show that either one was loaded.